Keiko manages the catalog of an online furniture shop. Overnight she had Claude draft descriptions for many products in one bulk submission, and this morning she wants to pull the drafts into her import script. She needs to know where to fetch them and what file format to expect.

Her submission is a Message Batch, which in the Claude API is a batch of Message creation requests. The Retrieve Message Batch results endpoint delivers its output:

```
GET /v1/messages/batches/{message_batch_id}/results
```

With her batch's identifier in place of `{message_batch_id}`, the endpoint streams the results as a `.jsonl` file, so her script should be written to read a streamed `.jsonl` file. Before fetching, Keiko can poll for completion with `GET /v1/messages/batches/{message_batch_id}`. The response to that call includes a `results_url` field, and a request to it gives access to the batch's results.